**So for local session transcripts, Anthropic installs some monitoring agent on laptops that sees all file activity, right?**

No, nothing is installed on the device. For Compliance API local sessions (Claude Enterprise sessions on users' machines), Anthropic records each conversation on the server as its requests arrive at the Claude API. Collection stops at the requests that the client already sends.

A transcript therefore shows what Claude was asked to do and what it returned, and it is not a record of what happened on the machine. You see file and network activity only through the transcript's tool calls and tool results. Activity that never reaches the API, such as a local file that the session never sent, is not captured.